When a request in a Claude message batch fails, the error type should be read before sending it again: `"invalid_request_error"` signals that the request itself needs correcting first. In Go, the details are two levels down, at `r.Error.Error.Type` and `r.Error.Error.Message`. The value `r` is an `anthropic.MessageBatchErroredResult`, the Anthropic Go SDK's type for errored Message Batches API results.

```go
func report(r anthropic.MessageBatchErroredResult) {
    if r.Error.Error.Type == "invalid_request_error" {
        fmt.Println("fix before resubmitting:", r.Error.Error.Message)
        return
    }
    fmt.Println(r.Error.Error.Type, r.Error.Error.Message)
}
```